Listeners of a language-learning radio app can tap thumbs-down on a grammar explanation, and the team wants each vote tied to the exact reply that earned it. Their backend reads Claude's stream over raw HTTP and has been searching the final events for an identifier, without luck.

The identifier comes at the beginning. In the Claude API's raw stream, delivered as Server-Sent Events (SSE), the `message_start` event fires once at the start and contains message metadata:

```
event: message_start
data: {"type":"message_start","message":{"id":"msg_...","type":"message",...}}
```

The `id`, in the form `msg_...`, lives inside the `message` object and not at the top level of the payload, so the path is `message.id`. The closing event offers no such field; its data is just `{"type":"message_stop"}`. The backend should capture `message.id` when the first event is parsed and attach it to any vote that arrives later.